An enum member, a union variant or a field may be unknown to a given version of the Anthropic SDK for Ruby, and meeting one should not make the code fail. Code that breaks in that situation counts as an Important finding, reported alongside functional bugs. Reviewers take this instruction from REVIEW.md in the GitHub repository anthropics/anthropic-sdk-ruby.